**`DISABLE_COMPACT` in settings files and mods**

`DISABLE_COMPACT` is the Claude Code variable that turns off compaction, the summarizing of a conversation. Version 2.1.311 (October 26, 2026) made it one-directional in two places: settings files and a mod's `$.env.set`. Set from either of them, it can only turn compaction off, and it cannot turn compaction back on.